A developer building a recipe-suggestion app in Python noticed that the first Claude request after startup never showed up in her monitoring, although later ones did. Her startup code sent a warm-up message first and set up OpenTelemetry afterwards.

The Anthropic Python SDK supports OpenTelemetry tracing, in which operations are recorded as spans. A tracer provider is the object those spans go through, and it has to be registered before the first call that should be traced. Registration is done with `trace.set_tracer_provider(provider)`, using `trace` from the `opentelemetry` package. Moving that line above the warm-up request puts the setup in the right order.

```python
from anthropic import Anthropic
from opentelemetry import trace
from opentelemetry.sdk.trace import TracerProvider
from opentelemetry.sdk.trace.export import ConsoleSpanExporter, SimpleSpanProcessor

provider = TracerProvider()
provider.add_span_processor(SimpleSpanProcessor(ConsoleSpanExporter()))
trace.set_tracer_provider(provider)  # before the first call to trace

client = Anthropic()
message = client.messages.create(
    model="claude-opus-5-6",
    max_tokens=1024,
    messages=[{"role": "user", "content": "Hello, Claude"}],
)
```